**Reading `usage` after the SDK resumes a turn**

`usage` normally gives the total for the entire turn when the Claude SDK has resumed it automatically under Resumable Messages (beta). The exception is a turn served by more than one model. There, `usage` is limited to the last model that served the turn, and the figures for all of the models are in `usage.iterations`.